**Access on linked accounts** is the area of the Cyber Verification Program's page in Anthropic's Verification Portal where access levels are turned on. Once an organization is approved for the program, it turns the levels on for each linked AWS account or Google Cloud project, meaning one it has proved it administers. The portal can ask for billing details first, and a change can take some time to reach the account.